**Q: Every tenant of ours has a different MCP server URL, and dynamic registration isn't something we offer. What's the recommended setup for Claude, and is configuring it once enough?**

A Client ID Metadata Document (CIMD) is the recommended path for a Claude connector whose server URL varies per customer and where Dynamic Client Registration (DCR) isn't available.

The requirement applies to each customer's authorization server. Every one of them must advertise both CIMD values in its metadata: `"client_id_metadata_document_supported": true`, and `"none"` in `token_endpoint_auth_methods_supported`. If a particular customer's server lacks them, Claude normally falls back to DCR for that customer, and DCR needs a `registration_endpoint`, which your setup doesn't provide. Check the metadata of each customer's authorization server for both values.